**What scale values should a zoom use in a Slack GIF?**

Anthropic's slack-gif-creator skill gives separate ranges for each direction. Zooming in scales the content from 0.1 to 2.0 and crops the center. Zooming out scales from 2.0 to 1.0, finishing at the original size. The two ranges are therefore not mirror images: zoom-in begins far smaller than normal size, while zoom-out stops at normal size. The skill describes the effect as a matter of both scale and position. As an optional extra for drama, it says motion blur can be added with a PIL filter.